**Full-resolution brightness, quarter-resolution color**

Brightness is kept at full resolution while color is kept at a quarter of it: that is how a raw video frame from the Zoom Video SDK is laid out. The full-size plane holds luminance and is labelled Y. Two smaller planes hold chrominance, labelled U and V, each at 1/4 resolution. The Zoom plugin's Linux Video SDK guide, found in the partner-built folder of Anthropic's knowledge-work-plugins repository, identifies this three-plane arrangement as YUV420, or I420.